**Q: Steps to switch Claude's effort level mid-conversation?**

Use per-message effort, a beta feature of the Claude Messages API on select models such as Claude Opus 5.6. There are three steps:

1. Add a message with `role: "system"` to the `messages` array. Its `content` is empty, and the new level goes in `output_config.effort`.
2. Include the beta header `mid-conversation-output-config-2026-07-01`.
3. Keep the request's top-level effort value the same as before.

The added message looks like this:

```json
{"role": "system", "content": [], "output_config": {"effort": "low"}}
```

Step 3 matters for caching. With the top-level value and the earlier messages untouched, the cached prefix still matches, while a top-level change can invalidate all or part of the cache.